**`AsyncWork.poller` and `AsyncWork.worker`**

`AsyncWork.poller` and `AsyncWork.worker` are hand-written methods in `resources/beta/environments/work.py`, a generated file in anthropic-sdk-python. Both are whole methods added after the generated ones, and their imports from the hand-written `lib/` directory are placed inside the method body. The repository's CLAUDE.md cites them as examples of the kind of addition to a generated file that is usually fine when new generator output is merged in.